A business analyst who needs a forecasting baseline can assume that tomorrow equals today, an approach called the naive forecast. Borrowing the value from the same day last week or year instead is the seasonal naive method. Using the trailing average is a moving average forecast, and fitting a line to past data is a linear trend, which should be reserved for trends that are clearly linear. These four simple methods, meant for analysts rather than data scientists, make up the forecasting list in the statistical-analysis skill of Anthropic's Data Analyst plugin.